# How to prompt Claude for research, with or without subagents

Claude's latest models can find information in multiple sources and synthesize it. The steps below improve the results.

**1. Define success.** State what a successful answer to the question looks like.

**2. Ask for verification.** Tell Claude to confirm information across several sources.

**3. Add structure for complex questions.** This sample prompt helps Claude move through a large corpus methodically and critique its findings as it goes:

```text
Search for this information in a structured way. As you gather data, develop several
competing hypotheses. Track your confidence levels in your progress notes to improve
calibration. Regularly self-critique your approach and plan. Update a hypothesis tree or
research notes file to persist information and provide transparency. Break down this
complex research task systematically.
```

**4. Offer subagent tools if work can be delegated.** A subagent is a specialized agent to which Claude hands part of a task. The latest models notice when delegation would help and do it proactively, so no instruction to delegate is required. Your part is to make subagent tools available and describe them well in the tool definitions.

**5. Watch how often delegation happens.** Claude Opus 4.6 leans strongly toward subagents and may spawn them when working directly would do. Claude Opus 5 is also quicker to delegate than prior models. If the use looks excessive, tell Claude to reserve subagents for parallel tasks, isolated context, or independent workstreams that share no state. Simple tasks, sequential operations, single-file edits and work that must keep context across steps should be done directly.